**Q: I put a cache breakpoint on my last tool and expected Claude's system prompt to be cached too, since the system prompt obviously comes first. It wasn't. Why?**

The system prompt doesn't come first. Behind the scenes, the parts of a request are joined in this order when fed into Claude:

1. Tools
2. System prompt
3. Messages

A prompt cache breakpoint (`"cache_control": {"type": "ephemeral"}`) caches everything up to its position in that sequence. On your last tool, it covers the tool definitions and stops there, leaving out both the system prompt and the messages. To include the system prompt, place a breakpoint on the system prompt's text block, which falls after the tools in the joined order.